**The optional `idp_hint=claude` page**

The `idp_hint=claude` page is an optional page on an MCP connector's authorization server, shown when Claude sends that parameter because a person chose to sign in with Claude. It lets people see the developer's site before they reach Claude's approval page. The page holds one Claude button and the product's name. It applies to the beta sign-in option for remote connectors with a Verified listing, and the alternative is redirecting straight to the approval page.